**`OTEL_TRACES_EXPORTER` and the beta flag**

`OTEL_TRACES_EXPORTER` selects the exporter for OpenTelemetry traces in the Claude Agent SDK, but it does not enable them alone. Traces are in beta and also require `CLAUDE_CODE_ENHANCED_TELEMETRY_BETA=1`. With both set, plus the general `CLAUDE_CODE_ENABLE_TELEMETRY=1` switch, traces carry spans for each interaction, model request, tool call, and hook. Hook spans further require detailed beta tracing (`ENABLE_BETA_TRACING_DETAILED=1` and `BETA_TRACING_ENDPOINT`), a pair that also changes where logs and traces go.

```python
OTEL_ENV = {
    "CLAUDE_CODE_ENABLE_TELEMETRY": "1",
    "CLAUDE_CODE_ENHANCED_TELEMETRY_BETA": "1",
    "OTEL_TRACES_EXPORTER": "otlp",
}
```